Marcus, a data engineer, wants to backfill a warehouse table with each employee's Claude token usage as far into the past as he can. His first draft sends a bare date from 2025.

That value breaks two rules of the Claude API's Get Per-User Token Usage endpoint. The required `starting_at` parameter, the inclusive start of the range, must be a timezone-aware RFC 3339 date-time. It must also be no earlier than 2026-01-01T00:00:00Z. A third rule limits lookback: on the first page, `starting_at` has to fall on a UTC day no more than 456 days before the current UTC day.

```http
GET /v1/organizations/analytics/user_usage_report?starting_at=2026-01-01T00:00:00Z
```

This request works only while that day is inside the 456-day window. The endpoint is a legacy Claude Enterprise plan report, needs an API key with the `read:analytics` scope, and new integrations should use `GET /v1/organizations/analytics/usage`.